Before pasting a prompt into Claude Code, a contractor porting a client's codebase to Rust finds two bracketed blanks and asks what belongs in them. The prompt is the gap inventory prompt from Anthropic's Claude Code Migration Kit, `prompts/02-gap-inventory.md`. The first blank, `[name your gap]`, is the thing the target language demands that the source language let developers keep in their heads. The kit's examples are ownership and lifetimes for Rust, interface contracts, nullability for TypeScript strict, and error propagation. For a Rust port, he would write ownership and lifetimes. The second blank, `[reviewer model]`, names the model that runs the skeptic reviewers, the agents that attack the inventory's entries. He does not pick it on the spot: it comes from the Model plan signed off at the feasibility gate.